**How do I measure the tokenizer difference on my own prompts?**

*I don't want a rule of thumb. Can I see exactly how our workload's token count changes between two Claude models?*

Yes. The token counting endpoint applies the tokenizer of whichever `model` you pass, so send an identical request twice, first with the model you run today and then with the one you intend to adopt. With Anthropic's Python SDK:

```python
client = anthropic.Anthropic()

for model in ["claude-opus-4-6", "claude-fable-5-2"]:
    response = client.messages.count_tokens(
        model=model,
        system="You are a scientist",
        messages=[{"role": "user", "content": "Hello, Claude"}],
    )
    print(model, response.json())
```

Swap in your real system prompt and messages, then compare the two `input_tokens` values. The gap between them shows the tokenizer difference for that request.